**What responses should my code handle when it pulls a user out of a Claude Enterprise group?**

Plan for three outcomes from `DELETE /v1/organizations/rbac_groups/{rbac_group_id}/members/{user_id}`, which needs an Enterprise Admin API key with `write:rbac_groups`. A 404 means the user isn't in that group. A 400 comes back for a `scim` group, because your identity provider manages its membership. Success returns a confirmation:

```json
{
  "rbac_group_id": "rbac_group_01UvWxYzAbCdEfGhIjKlMn",
  "user_id": "user_01AbCdEfGhIjKlMnOpQrSt",
  "type": "rbac_group_member_deleted"
}
```

The word "deleted" in that `type` refers to the group membership only. The person remains a member of their organization afterwards, so don't record this response as an offboarding.